**Q: On Linux, I thought a server Claude starts inside the Claude Code sandbox could be reached by any later command. Right?**

No. Claude Code 2.1.326 updated Claude's sandbox instructions on Linux to explain that a server is reachable only from the command that started it. That release made other Bash safety changes too. Bash permission checks were improved so that some commands now ask first, or are refused where no one is available to answer. Bash sandbox protections were also improved on macOS, Linux and WSL.